Fifteen tools appear on the marketplace page of one Claude plugin for private company research, and 12 of them have names that open with `get_company_`. The three that fall outside this pattern are `company_advanced_search`, `api_rag` and `api_chatcbi`. The plugin with this set of tools is CB Insights, listed in the Claude plugin marketplace.